**Guide: Matching Filevine Data to a Tool Name in Claude's Filevine API Connector**

The Filevine API Connector puts the Filevine API within Claude's reach by way of an MCP server, so that users can deal with Filevine without leaving Claude. It is meant for retrieving and working with Filevine data: projects, contacts, documents, notes, tasks, and other supported resources and workflows. The tool names on its marketplace listing point to the kind of record involved, and this guide sorts some of them on that basis.

**If the question is about a contact,** look to the names that start with `get_fv_app_Contacts`. The general entries are `get_fv_app_Contacts` and `get_fv_app_Contacts_2`. Contact details appear in `get_fv_app_Contacts_addresses`, `get_fv_app_Contacts_emailaddresses` and `get_fv_app_Contacts_phones`. The remaining three are `get_fv_app_Contacts_Countries`, `get_fv_app_Contacts_PrimaryLanguages` and `get_fv_app_Contacts_projects`.

**If the question is about a document,** four names apply: `get_fv_app_DocumentSearch`, `get_fv_app_DocumentSeries`, `get_fv_app_Documents` and `get_fv_app_Documents_2`.

**If the question is about a folder,** there are again four: `get_fv_app_Folders`, `get_fv_app_Folders_2`, `get_fv_app_Folders_children` and `get_fv_app_Folders_list`.

**If the question is about a note,** the listed name is `get_fv_app_Notes`.

A pattern runs through the contact, document and folder groups. Each has a base name and a second entry with the suffix `_2`, as in `get_fv_app_Folders` and `get_fv_app_Folders_2`. Every tool named in this guide also shares the prefix `get_fv_app_`.